A cost basis only works if the rates behind it are multiplied out and visible, so internal artifacts show any rate on file, from either the environment route or the plant's rates page. Chat confirmations are stricter. After a rate is saved, it is acknowledged without its value, for example "labor rate is confirmed in the plant profile". Announcing that a number is deliberately not being restated and then including it still restates it. Both rules govern the skills of the Claude for Manufacturing plugin.